RBI definitions, the type files that Sorbet reads, ship with the Anthropic Ruby SDK and are comprehensive. The gem supplies them without depending on sorbet-runtime. To make request parameters typesafe, build them from the SDK's classes, for example `Anthropic::MessageParam`. A plain hash such as `{role: "user", content: "Hello, Claude"}` is accepted too, though it is not typesafe.

```ruby
anthropic = Anthropic::Client.new
anthropic.messages.create(
  max_tokens: 1024,
  messages: [Anthropic::MessageParam.new(role: "user", content: "Hello, Claude")],
  model: Anthropic::Model::CLAUDE_OPUS_5_6
)
```